`client_id` goes on an `agent_identity.wag.authorization_servers` entry when the authorization server requires a client. The entry is part of the setup for workload authorization grants (beta) in the self-hosted Claude Managed Agents settings file:

```yaml
agent_identity:
  wag:
    authorization_servers:
      - issuer: https://login.example.com
        client_id: cma-deployment-1
        urls:
          - https://mcp.example.com/tickets
```

With Keycloak, list only one MCP server's full URL in `urls`. Keep each token endpoint out of `agent_identity.direct.audiences`, because an MCP server could offer an agent token there as a grant.